`ai_companion:read:search` is a Zoom MCP (Model Context Protocol) scope that searches across Zoom Meeting, Zoom Chat and Zoom Doc and returns the most relevant results for the query. The Zoom plugin's `zoom-mcp` skill also describes four meeting and recording scopes:

| Scope | What it allows |
|---|---|
| `meeting:read:search` | Search and view meetings |
| `meeting:read:assets` | View a meeting's assets |
| `cloud_recording:read:list_user_recordings` | List all cloud recordings for a user |
| `cloud_recording:read:content` | Read recording content |